Setting `max_retries=10` on the Anthropic SDK client protects a hand-written loop for async tools on the Claude Messages API. With async tools, the application keeps slow jobs running while the conversation goes on, so a loop that dies takes those jobs with it: its `finally` block stops any work still in progress. The SDK's default is only 2 retries, few enough that a short API overload can end the loop within seconds. Raising the value makes the client retry more times before it gives up.